**Reporting suspected infringement and blocking the crawler**

A copyright holder who believes that a user is infringing their copyright can find an Anthropic article on how to report it. A site owner who wants to know whether Anthropic crawls data from the web, and how to block the crawler, has a separate article to consult. Each one appears on privacy.claude.com among the privacy articles for API, Console, Team and Enterprise customers, which the Anthropic Privacy Center groups as the Commercial Customers collection.